When someone wants Claude Cowork to operate on their own systems directly, for example while preparing a review of the sales pipeline, they link those tools to it while keeping control over permissions and access. The place to do this is inside Cowork, by choosing Customize and then Connectors. These links between Cowork and a user's tools are called connectors.